At a materials company, the finance group uses Claude inside spreadsheets and email, while a laboratory group uses it for research. The operations lead supporting both is compiling a list of which kinds of Claude activity the organization can retrieve records for, and how mature each option is.

Anthropic's update of August 26, 2026 on Claude's Compliance API, the interface for seeing how Claude is used across an organization, supplies the entries. Coverage for the Microsoft 365 add-ins was in beta as of that date, and Anthropic named four of them: Excel, Word, PowerPoint, and Outlook. Coverage for Claude Science was in beta too. The lead should mark these differently from Claude Cowork (desktop, web, and mobile) and Claude Code (CLI and desktop), whose coverage the same update described as generally available.